**Internal or External on the consent screen? Setting up Google sign-in for Claude Desktop on 3P, and our project sits in our Workspace org.**

Pick **Internal**. In the Google Cloud Console, go to the project where you enabled Claude models for Google Cloud's Agent Platform (formerly Vertex AI) and open **APIs & Services → OAuth consent screen**. When the project belongs to a Google Workspace organization, the Internal user type is the one to select. It restricts the app to users in your Workspace, and Google requires no verification of it, whichever scopes it asks for. Internal is strongly recommended for enterprise deployments of the in-app Google sign-in, because the External type brings Google's OAuth verification process into play once you publish beyond test users.